A team that sketched out a plan with Claude and wants to keep going in Miro, Lucid, or Zoho Vani can move the board to any of those three tools. The option that does this in Claude Whiteboards, the beta shared board for thinking with Claude, is called "Send to." Its list of supported tools is set to grow over time.